**I'm building an alert that counts compaction-related thinking breaks by matching `compaction_summary` in the Claude API's diagnosis header. Is that enough?**

It will undercount. The diagnosis header describes why a replayed `thinking` block failed the preserved-thinking prefix check, which requires the earlier conversation to be unchanged. When a harness compacts to a summary plus the recent tail, the header's pattern word depends on how much was removed. One code path can therefore produce `tail_kept` on one conversation, `compaction_summary` on another, and `unknown` with `kind=blocks_replaced` on a third.

Key the alert on the kind instead: `blocks_removed` or `blocks_replaced`. Then confirm the cause with the attribution lines from the `prefix_diff.py` diff script, such as `messages[i..j] removed` or `messages[i..j] replaced by 1 message(s)`. No single pattern word identifies this cause reliably.